Audio stays on the machine in every case, while meeting text goes out under one condition: the user explicitly sends context that policy has authorized to a cloud agent or summarizer they have connected. That is how the Claude marketplace listing for a local meeting-recording plugin states what does and does not leave the device. The plugin making this claim is Minutes Conversation Memory.